**Q: We run both Orion Connect and Addepar. Which one does the rebalance review pull from?**

The one you name. When more than one connected tool could supply a household's holdings and performance, most often two portfolio platforms, the portfolio-rebalance-review skill in Anthropic's Claude for Financial Advisors plugin applies its Ask-Once, Then Route Convention in a fixed order:

1. Claude says which platform it will search and that it will ask about the book of record next.
2. It runs one household or entity search, in that platform only.
3. It asks you once which platform is the household's book of record.
4. It pulls only from that platform for the rest of the review.

Searching the second platform before you answer, guessing, and merging both are all forbidden.